# Token Weather: the idea compared with the finished mod

Token Weather, a Claude Code mod that forecasts context-window use above the prompt, began as one of ten mod ideas written by Claude. The idea was described as "_A weekend build._" and pitched as answering "why did Claude forget that?" at a glance. It was built, along with two other ideas picked by number, from the prompt "implement 1,2,7. give me zips for them. test them in claude code and get me screenshots of what they look like when used." The build ran in an internal workspace, so its transcript was not shared, but the README lists what changed.

| Aspect | Idea or first version | Finished mod |
|---|---|---|
| Chart | Drawn with the `Svg` element | A row of block characters, because the terminal can't draw `Svg` |
| Icons | Emoji, absent from the test terminal's font | Single-width text symbols that line up in any terminal font |
| Token counts | Source unconfirmed | `$.session.usage()`, matching the status line's `total_input_tokens`, `context_window_size` and `used_percentage` |

Reading those counts is free: the mod requests no breakdown, so no token-count request goes out, and it makes no model call.

The result is a single line refreshed after each turn. It gives an icon and word for how full the window is, the percentage and tokens used, a chart covering the last 12 turns, and what the last turn added:

```text
 ☂  Showers  67% of context  134.4k / 200k   last turns ▁▂█  ▲ +98.3k last turn
```